Lift-pass software at a ski resort has a Ruby admin site and a Go service at the gates. An engineer copied the line that shows what is attached to an agent's session from the Ruby code into the Go code, and the Go version will not accept the lowercase names.

The call lists session resources in Claude Managed Agents (beta), such as mounted GitHub repositories, and its capitalization depends on the SDK language:

| SDK languages | Call |
| --- | --- |
| Python, TypeScript, Ruby | `client.beta.sessions.resources.list()` |
| Go, C# | `client.Beta.Sessions.Resources.List()` |

Both spellings map to the same request, `GET /v1/sessions/{session_id}/resources`. The fix is to use the capitalized form in the Go service. Field names follow the same pattern: each resource has an `id`, which Go and C# write as `ID`. That identifier is what later updates use, for example when rotating a repository's authorization token.